All day-to-day work on a pet-care reminder app happens in the iOS Simulator, and the release date is approaching. Its developer uses Claude through Apple's Foundation Models framework and hopes that one credential setup will serve both the Simulator and the shipped build.

Claude for Foundation Models, a beta Swift package for the OS 27 betas, treats the two stages differently. Shipping takes either App Attest (`auth: .appAttest`, which needs no back end) or a proxy on the developer's own back end (`auth: .proxied`).

App Attest does not function in the Simulator. To develop without it, the developer gets a Developer API key scoped to one workspace from the Claude Console and passes it with `.apiKey`:

```swift
let model = ClaudeLanguageModel(
  name: .sonnet5,
  auth: .apiKey(ProcessInfo.processInfo.environment["ANTHROPIC_API_KEY"] ?? "")
)
```

Before release, the key gives way to App Attest or the proxy.